"Only use reputable fishkeeping sites, and never quote that one forum" is what an aquarium-care app's system prompt says. The developer would rather have that rule set in configuration than in prose.

Domain filtering on Claude's web search tool does this in the Messages API. `allowed_domains` includes results only from the listed sites:

```json
{"type": "web_search_20250305", "name": "web_search", "allowed_domains": ["example.com", "trusteddomain.org"]}
```

`blocked_domains` works the other way and never includes results from the listed sites:

```json
{"type": "web_search_20250305", "name": "web_search", "blocked_domains": ["untrustedsource.com"]}
```

The developer has to choose one, because a request containing both fields gets a 400 error. An allow list fits this app, since it has a short set of trusted sites and a forum left off that list is excluded anyway. A block list would fit if only the forum needed to go.